MCP tunnels, described by Anthropic on July 28, 2026 as a research preview, connect Claude to Model Context Protocol (MCP) servers that sit inside a private network. The servers are not exposed to the public internet. Teams can use tunnels to bring internal tools to Claude with no inbound firewall rules, no public endpoints and no IP allowlisting on the origin.